**Glossary of Claude Code identifiers from releases 2.0.12 to 2.0.28**

Each entry gives a name used in configuring or building on Claude Code, Anthropic's agentic coding tool, and the release that introduced or changed it.

**`@anthropic-ai/claude-agent-sdk`**: The package that users were asked to migrate to for future SDK updates when 2.0.25 removed the legacy SDK entrypoint.

**`--max-budget-usd`**: A flag added to the SDK in 2.0.28.

**.gitignore**: Since 2.0.28, no longer respected when Claude Code discovers custom slash commands, subagents and output styles.

**`BASH_DEFAULT_TIMEOUT_MS`**: The variable that customizes the handling of long-running bash commands. Version 2.0.19 started auto-backgrounding such commands instead of killing them.

**`CLAUDE_CODE_DISABLE_NONESSENTIAL_TRAFFIC`**: A variable that, as of 2.0.17, also turns off release notes fetching.

**`extraKnownMarketplaces`**: The means of repository-level plugin configuration, added in 2.0.12 for team collaboration. Marketplaces are where plugins, which extend Claude Code, come from.

**`HTTP_PROXY` and `HTTPS_PROXY`**: Two variables that OTEL (OpenTelemetry) in Claude Code has supported since 2.0.17.

**`owner/repo#branch`**: The example of fragment syntax given in 2.0.28, which added branch and tag support for git-based plugins and marketplaces.

Sorted by release, 2.0.28 covers three of these entries and 2.0.17 covers two, while 2.0.12, 2.0.19 and 2.0.25 account for one each.